**How to use the attorney brief from /termination-review**

These steps are for a non-lawyer using the `/termination-review` skill in Anthropic's employment-legal plugin. If you say that no attorney has reviewed the termination, the skill directs Claude to give you a brief to bring to one. Work through it in this order.

1. **Confirm the basics.** The brief opens with the employee, the jurisdiction, the reason and the planned date.
2. **Read every high-risk flag.** Each flag the review surfaced appears with detail. The skill names seven: a recent complaint, protected leave, protected class combined with timing, whistleblower, thin documentation, comparator, and a contract or handbook promise.
3. **Check the jurisdiction findings.** These cover final pay, PTO (paid time off), required notices and mass-layoff rules, along with where each finding was cited from.
4. **Review severance and release.** This analysis includes any OWBPA or older-worker-protection angles. OWBPA is the federal law that sets specific release requirements when the employee is 40 or over.
5. **Note what is unresolved.** Open questions are listed as their own item.
6. **Understand what could go wrong.** The brief states the claim theory that the fact pattern supports.
7. **Bring the suggested questions.** The skill proposes four. Is this a clean termination? Do we need more documentation first? Does the release need specific language? Do we need to stagger decisional units? A decisional unit here refers to the group of employees covered by the same termination decision or program, which matters for group-termination release rules.

Until you can give an explicit yes about attorney review, expect a marked draft rather than a "Clear to proceed" result.